`workos` is one of the skills in the WorkOS plugin on the Claude marketplace. It says to start new AuthKit setups with the command below, which needs no WorkOS account:

```
npx workos@latest install
```

The skill is meant for use when a user asks for a WorkOS docs URL, a WorkOS term, or a dashboard field. Examples it names include the Sign-in endpoint and `initiate_login_uri`.